Runners tell their coaching app about a sore knee or a new personal best at the end of a chat, and the next chat sometimes knows nothing about it. The backend removes each conversation with a single delete call as soon as the runner closes it.

In self-hosted Claude Managed Agents, the sandbox has to save an agent's changes to a memory store. If the session is deleted before the sandbox saves, those changes can't be recovered. Whenever a session uses a memory store, replace the single delete with a sequence that gives the sandbox time:

1. Wait until the session isn't `running`.
2. Copy any `/workspace` files you need, because archiving removes the volume.
3. Archive the session.
4. Wait 2 minutes.
5. Delete the session.

The notes already lost from past chats stay lost. The new sequence protects future ones.